**Retention is on in Claude Desktop, but I still see chats and tasks older than the limit. Bug?**

Not necessarily. `chatSessionRetentionDays` and `taskSessionRetentionDays`, the third-party-mode keys that delete chats and tasks after a number of days without activity, leave some things in place. Claude Desktop keeps, for example:

- sessions running or on screen in the active window
- chats and tasks of a project that was used in the period or has a scheduled task on
- that scheduled task's runs too, but only while the project coordinator is on and can run
- sessions under another computer login or organization ID
- unlisted background tasks
- a task's artifacts

These are examples and not a complete list. Also check the value itself, since an unreadable one deletes nothing.